**Why don't my mod's hotkeys and `focus: true` work in the Claude Code VS Code extension?**

*I assumed keyboard behavior carried over from the terminal. In the chat panel my buttons ignore their keys and the pane often opens unfocused.*

It doesn't carry over. In the VS Code panel, a mod's buttons have no hotkeys. Users either click a button or press Enter on it once it has focus.

As for the pane, `focus: true` is a request:

```javascript
await $.ui.open({ id: 'hello-tabs', focus: true })
```

The panel grants it only when three things are true together: the panel has focus, Claude is idle with no question waiting, and the prompt box is empty. If there's draft text in the prompt box or Claude is mid-turn, the request isn't granted, so make sure the pane is usable by clicking.